**What your own search server receives from Claude Desktop**

A self-run search server behind Claude Desktop on third-party (3P) should read the search terms from the JSON request body, because the URL never changes from one search to the next: the app fills no placeholders in it. Requests arrive as HTTP `POST` with `Content-Type: application/json`, plus whatever headers the entry's `headers` object and its `headersHelper` executable supply. The body looks like this:

```json
{"q": "<search terms>"}
```

This request format applies when the built-in `websearch` server, configured under `managedMcpServers`, has `provider: "custom"` and the server's address in `customUrl`.